**Channel playlist scopes in Zoom Video Management**

Add channel playlists, List channel playlists and Delete channel playlists are the Zoom Video Management endpoints for a channel's playlists. They use `channel_playlists` scopes, separate from the granular OAuth scopes for playlists themselves. The Zoom plugin's oauth skill reference (anthropics/knowledge-work-plugins) lists them as below, each also with an `:admin` suffix, for instance `video_mgmt:write:channel_playlists:admin`.

```
Add channel playlists      video_mgmt:write:channel_playlists
List channel playlists     video_mgmt:read:list_channel_playlists
Delete channel playlists   video_mgmt:delete:channel_playlists
```